Being admin of her own team's organization seemed like enough to a developer at a brewery group who runs an internal production-scheduling assistant on Claude Platform. Then she learns that a colleague linked two subsidiary organizations in Anthropic's application site, and she holds no admin role in either.

That site is the Verification Portal, and the gap matters for Enterprise Frontier Safeguards (EFS, in beta). An applicant needs the Organization Admin role in each organization already linked in the portal. This requirement holds on Claude Platform, Claude Platform on AWS and Claude Models on Google Cloud (Anthropic managed). She has to obtain the role in both subsidiaries, or have someone who holds it everywhere apply.

Claude Platform adds further conditions: Organization Admin in the applying organization, and a sign-in with a work email address on the company's domain. An individual account can't apply.